**A budget question before a rewrite**

The finance lead at a car-repair chatbot company has one condition for approving a change to how conversations are sent to the Claude API: explain what happens to the bill and to throughput. The engineers add that they already use caching and want to avoid hand-written plumbing.

The change under review is Message Threads, the Claude API feature used through the `thread` field. Each concern has a counterpart in the feature. Threads can be combined with `cache_control`, so adopting them does not rule out that setting. Threads have an effect on price and on rate limits, which means the old cost and capacity estimates should be redone rather than carried over. And there are SDK helpers by language, so the engineers should look for the helper for the language the chatbot is written in before writing their own thread handling.